When a deployment finishes, release engineer Gustavo wants his pipeline to mark the matching Linear task as finished. He knows the column is called "Done" but has no field that takes that word.

In the Linear GraphQL API, an issue's stage is a workflow state, and it is set by ID. The linear-api skill's reference in Anthropic's claude-tag-plugins repository says that moving an issue to a state such as "In Progress" or "Done" means setting `stateId` to the workflow state's UUID. That UUID is looked up per team:

```graphql
team { states { nodes { id name type } } }
```

Gustavo runs this for the team that owns the issue, finds the node whose `name` is "Done", and passes its `id` as `stateId` in the input of `issueUpdate(id, input)`.